**Porting an MCP server declaration from C# to Go**

Capitalization of acronyms is what changes when Claude Managed Agents (beta) code moves from the C# SDK to the Go SDK. C# writes `McpServers`, `McpServerName` and `Url`, whereas Go writes `MCPServers`, `MCPServerName` and `URL`. Java and PHP start in lowercase, with `mcpServers` and `mcpServerName`. All of these stand for the same Model Context Protocol (MCP) fields: `mcp_servers` for the list of servers, `mcp_server_name` for a toolset's server reference, and `url` for the endpoint.